**Giving an isolated Claude Code session a fresh SVN checkout**

For a team on SVN, an isolated session can start from a new checkout instead of a git worktree. One shell command does the work:

```bash
bash -c 'NAME=$(jq -r .name); DIR="$HOME/.claude/worktrees/$NAME"; svn checkout https://svn.example.com/repo/trunk "$DIR" >&2 && echo "$DIR"'
```

`jq` pulls `name` from stdin, `>&2` keeps SVN's messages off stdout, and the closing `echo` is what Claude Code reads as the path. The URL is a placeholder for your repository. Register the command under `hooks.WorktreeCreate` as a hook with `"type": "command"`, escaping the double quotes for JSON.